Yuki, a designer, has a static picture of a new booking screen. Stakeholders keep asking how it will feel to use, and she has been faking the flow by flipping between slides.

Claude Code can be asked to build something clickable from the picture. The Claude Code prompt library describes two steps for turning a mockup into a working prototype. First, Yuki gives Claude the mockup image in one of three ways: she pastes it, drags it in, or @-mentions it, which means referring to the file by its name after an `@`. Then she sends:

```text
here is a mockup. build a working prototype I can click through, matching the layout and states shown
```

The image goes in before the prompt is sent, because "here is a mockup" refers to it. The wording asks Claude to match both the layout and the states that the mockup shows.